**Small `max_tokens` combined with a no-thinking prompt line**

A small `max_tokens` value could work on Claude Fable 5.1 when the prompt also included a line such as "answer directly without deliberating," because that model usually obeyed and skipped thinking. Claude Fable 5.2 still thinks at `medium` effort and above despite the line, and thinking tokens count toward `max_tokens`. The same Messages API request can therefore run out of tokens before producing any text. Raise `max_tokens` or lower the effort level.